**A plugin that is listed but not promoted**

In Claude Code, a marketplace plugin can show up in its usual place in the Discover tab of `/plugin`, with no pin at the top and no install tip beneath the spinner. For a Terraform plugin keyed to `.tf` files and the `terraform` command, this is what happens in a session that has touched neither. The plugin isn't hidden or moved down the list. This is the expected state for as long as the session matches none of the signals in the plugin's `relevance` block.